A veterinary clinic group wants an assistant that checks vaccination records for dozens of pets. Today each lookup goes back through the model, one pet at a time, and the wait adds up.

Programmatic tool calling on the Claude API lets Claude write one script that runs the lookups in a code execution container. A tool definition's `allowed_callers` field states which contexts can call that tool. To open a tool to Claude's code, list `code_execution_20260120` there and include the `code_execution` tool (version `code_execution_20260120` or later) in `tools`. With the Python SDK:

```python
client = anthropic.Anthropic()

response = client.messages.create(
    model="claude-opus-5-6",
    max_tokens=4096,
    messages=[{"role": "user", "content": "Which pets are overdue for boosters?"}],
    tools=[
        {"type": "code_execution_20260120", "name": "code_execution"},
        {
            "name": "get_vaccinations",
            "description": "Returns a pet's vaccination records as JSON objects.",
            "input_schema": {
                "type": "object",
                "properties": {"pet_id": {"type": "string"}},
                "required": ["pet_id"],
            },
            "allowed_callers": ["code_execution_20260120"],
        },
    ],
)
```

Claude Haiku 4.5 accepts this tool version but doesn't support programmatic tool calling.